`error instanceof Anthropic.SomeClass` is the shape of every check in a Claude API error handler written in TypeScript, with `SomeClass` standing for one of the SDK's exception classes such as `RateLimitError`. The classes hang off the default export of `@anthropic-ai/sdk`, and the checks live in the `catch` block around the call. Comparing the wording of an error message is never the way to identify a failure.

```typescript
import Anthropic from "@anthropic-ai/sdk";

const client = new Anthropic();
try {
  await client.messages.create({
    model: "claude-opus-5-6",
    max_tokens: 16000,
    messages: [{ role: "user", content: "Hello" }],
  });
} catch (error) {
  if (error instanceof Anthropic.RateLimitError) {
    console.error("Rate limited - retry later");
  }
}
```